Ending the conversation on a user message is required for Claude Mythos Preview and for Claude 4.6 and later models. To shape the reply on these models, put instructions in the system prompt, set `output_config.format`, or use structured outputs where the model supports them. Closing the request with a prefilled assistant message, known as prefill, gets this 400 from the Claude API:

```json
{
  "type": "error",
  "error": {
    "type": "invalid_request_error",
    "message": "This model does not support assistant message prefill. The conversation must end with a user message."
  }
}
```